**Generating text with Claude Opus 4.6 on Bedrock from Python**

A Python program that needs a reply from Claude Opus 4.6 on Amazon Bedrock passes the inference profile ID `global.anthropic.claude-opus-4-6-v1`, a `max_tokens` value and a list of messages. For this model, use the SDK installed by `pip install -U "anthropic[bedrock]<2"`, the last major version before API version `2026-10-21`, which the model doesn't support on Bedrock. The client to import from the `anthropic` package is `AnthropicBedrock`:

```python
from anthropic import AnthropicBedrock

client = AnthropicBedrock(
    aws_access_key="<access key>",
    aws_secret_key="<secret key>",
    aws_session_token="<session_token>",
    aws_region="us-west-2",
)

message = client.messages.create(
    model="global.anthropic.claude-opus-4-6-v1",
    max_tokens=256,
    messages=[{"role": "user", "content": "Hello, world"}],
)
print(message.content)
```